Dashboards, summaries and briefs are the things a user can build with one of the plugins in the Claude marketplace, which also handles questions about the user's data and analysis of performance. The data in question is Voyado Customer Engagement data, and the plugin whose listing describes these abilities is called Voyado Customer Engagement.